**Am I right that the earnings-analysis skill in Anthropic's earnings-reviewer plugin only digs into the misses and simply reports the beats?**

No. Step 5 of the skill's workflow, in the financial-services repository, requires an explanation for each key metric that beat or missed estimates, with four questions either way. For a beat, it asks what drove the outperformance, whether it was one-time or sustainable, whether management guided higher going forward, and how it affects the investment thesis. For a miss, it asks what went wrong, whether the problem was company-specific or industry-wide, whether management is taking corrective action, and again how it affects the thesis. The thesis question is the one that both lists share.